**Code that runs at a fixed point versus code that runs on the model's decision**

Some logic in an agent has to run at a set moment, regardless of what the model wants to do. Other logic should run only when the model judges, partway through its turn, that it is needed. The Claude Agent SDK for Python has a primitive for each case. Fixed timing belongs to hooks, callbacks that the SDK fires on lifecycle events such as `PreToolUse` or `Stop`. Timing left to the model belongs to tools, which are defined with the `@tool` decorator and fire when the model calls them.